A developer at a small wealth firm is adapting an estate workflow and wonders why the helpers that fetch data never point out an obvious mismatch, such as an account left out of a trust. Wouldn't flagging it on the spot save time?

In the estate-and-tax-brief skill of Anthropic's Claude for Financial Advisors plugin, this restraint is deliberate. Each data read goes to a subagent called `claude-for-financial-advisors:source-extract`, which returns a filled schema block: a set of fields as one system returned them. The subagents are told not to interpret, match or flag anything. Step 5 of the skill does the comparison, and it needs both sides as raw normalized lists. If a subagent judged the data early, it would pre-empt that comparison with a read that can't be audited. The developer should keep any matching logic out of the extraction reads.